Google Business Profile reviews still lacking an owner reply can be found and answered from Claude in three steps: locating the unanswered reviews, drafting responses, and publishing them. User approval sits between the second and third steps, so no draft is published until it is approved. The Windsor.ai for Organic Traffic plugin provides this workflow through its `/review-replies` command.